**I run our review cycle twice a year. Do I have to set Claude up from scratch every time?**

No. If you administer the performance review cycle each half, create a project in Claude Cowork from your working folder. The working folder is the one on your machine that holds the performance framework, rating definitions, review template and manager cycle instructions (for example People/perf-cycle), and that you gave Claude access to in the Claude desktop app. With a project made from it, the framework, instructions and memory stay attached.

One job remains yours when the documents change. A /manager-review skill is built from the cycle documents in the folder, so when you replace them, ask Claude to update the skill.